Before loading anything, a database analyst at a publishing house wants to design a table with one row per claude.ai conversation. He needs to know which columns he can fill from a listing call.

The Compliance API's List chats endpoint, `GET /v1/compliance/apps/chats`, lists chat metadata. Every object in the response's `data` array describes one chat with these fields:

- `id`, such as `claude_chat_abc123`, and `name`
- the timestamps `created_at`, `updated_at` and `deleted_at`
- `href`, the URL for viewing the chat in claude.ai
- `model`, the model selected for the chat
- `organization_uuid` and `project_id`, the latter a string or null
- `tags`, a map of tag keys to values
- `user`, the chat's creator
- `organization_id`, which is deprecated

His schema should make `project_id`, `deleted_at`, `model` and `user` nullable, since each of them can be null.